Repetitive checking steps most commonly become a Claude Code verification loop, a cycle where Claude checks and fixes its work, by being written as a skill. The quickest route is to have Claude ask about your workflow in an interview, using a prompt like this one:

```
/skill-creator Create a skill for verifying frontend changes end-to-end. Interview me about my workflow.
```

The command requires installing the skill-creator plugin, which Delba de Oliveira's article of July 22, 2026 called the fastest way to create a skill.